The **Specific Google data** level lets the Claude Console app of Claude Models on Google Cloud (Anthropic managed) request only the scopes a Google administrator specifies in the Google Admin console. All three of these must be specified:

```text
openid
email
https://www.googleapis.com/auth/claude.api
```

The `email` scope is also written `https://www.googleapis.com/auth/userinfo.email`. The Claude Console asks for no scopes beyond these.